**Claude writes the revised syllabus from the graph**

Claude can turn a finished dependency graph into an actual syllabus. Once the teacher has landed on a topic order in the graph, Claude writes the schedule week by week and maps each week to textbook chapters, in a form ready to hand to students. A sample request is "Write the revised schedule based on the reorder we landed on. Week by week, with chapter mappings." The teacher can also ask for the result as a document.